Intelligence, latency and cost have to be weighed against one another whenever an application sends work to Claude Fable 5. A developer who needs to shift that balance should look first to one control, and for the majority of tasks its recommended starting value is `high`. That control is effort, the primary lever for this trade-off on Claude Fable 5.